A training company based in Europe has signed up a group of learners in China, and its developer needs the browser-based Zoom sessions to load their files from the right place for them. The Zoom plugin's web reference, in Anthropic's knowledge-work-plugins repository, says that for users in China the Zoom Meeting SDK for Web should use the China-specific CDN (content delivery network). It is set with `ZoomMtg.setZoomJSLib`, on the `ZoomMtg` object that drives Client View, the full-page meeting mode:

```javascript
// Set before preLoadWasm()
ZoomMtg.setZoomJSLib('https://jssdk.zoomus.cn/{VERSION}/lib', '/av');
ZoomMtg.preLoadWasm();
```

Order matters here. The `setZoomJSLib` call has to come before `ZoomMtg.preLoadWasm()`, the call that preloads WebAssembly for faster init. The host is `jssdk.zoomus.cn`, `{VERSION}` is a placeholder in the path, and the second argument is `'/av'`.